RUM events in Datadog have their own pair of tools for use from Claude, separate from the general event tools `search_datadog_events` and `aggregate_events`. The search tool is `search_datadog_rum_events` and the aggregation tool is `aggregate_rum_events`. Feedback has a listed tool too, `submit_mcp_feedback`. All of them belong to the Datadog connector on Claude's marketplace.